A tool that summarizes pending state legislation runs long research jobs and continues them with a token when they are interrupted. Its developer budgets on the assumption that one job never makes more than eight web lookups.

That assumption needs an exception. On Claude's web search tool in the Messages API, `max_uses` normally limits the searches in a single turn, even when the turn spans several requests. Resumable Messages, a beta feature, changes the scope: when a turn is resumed with a resumption token, `max_uses` applies to each request and not to the whole turn.

```json
{"type": "web_search_20250305", "name": "web_search", "max_uses": 8}
```

With this definition, the first request and each token-resumed request are limited to eight searches apiece, so the turn's total can pass eight. The developer's estimate should account for how many times a job is resumed.